**`BetaAnalyticsActorType` (Claude API, beta organization Analytics)**

`BetaAnalyticsActorType` belongs to the Claude API's beta organization Analytics API. The reference describes it as the "Kind of identity a row's usage is attributed to." It is a string limited to four values, which are `"api_actor"`, `"federated_actor"`, `"service_account_actor"` and `"user_actor"`.

```
BetaAnalyticsActorType = "api_actor" or "federated_actor" or "service_account_actor" or "user_actor"
```